**When SSH sessions from Claude Desktop deliver no telemetry**

An OpenTelemetry collector that receives nothing from Claude Desktop Code sessions running over SSH in a third-party (3P) deployment calls for two checks on the collector address. One is whether the SSH host can reach it, which is required for export. The other is whether it is a loopback address, because SSH sessions do not send to one at all. The address in question is the value of the managed-configuration key `otlpEndpoint`.